Ben administers tooling for a company with hundreds of GitHub repositories. He wants automated pull request reviews on `inventory-service`, scrolls to the bottom of the picker, and doesn't see it. He assumes something is wrong with permissions.

He's setting up Code Review, the Claude Code feature that reviews GitHub pull requests, a job done by an Owner or Claude Ship admin. The picker is the **Add a repository** dialog, and it loads only part of a long list. A repository missing from the scroll may simply not have been loaded, so the first step is to search for it by name.

If the search finds nothing either, access is the next thing to examine. The dialog lists a repository only if the Claude GitHub App can access it, which Ben can grant through **Install GitHub App**.